`telegram-correction-status-update` belongs to Telegram Posts Skills - Automations.app, a Claude marketplace plugin of 12 Agent Skills. The skill prepares correction, delay, cancellation, incident update and clarification posts, and it serves both Telegram channels and Telegram groups. As the plugin's listing describes it, the posts are prepared with accurate chronology, uncertainty, clear action and evidence.